**`claude plugin validate` for a shader that breaks a rule**

`claude plugin validate` is a Claude Code CLI command that checks a mod's directory, including a shader file that a `Shader` element names for a backdrop in the Desktop app's Code tab. Shader files are written in a subset of TypeScript, without `while` loops, recursion, or imports from other files. When the file breaks a rule, the backdrop shows only its `Svg`, and the command's output names the line to fix. For a mod named `glow`, run this from `~/.claude/skills/` in your shell:

```bash
claude plugin validate ./glow
```